Homeowners email an appliance repair company with photos and fault descriptions. The dispatch agent reads them, then runs shell commands with a scheduling key to book a technician. It works, but whoever writes an email is also writing text that the agent reads.

Claude Managed Agents (beta) has a specific recommendation for an agent that reads tickets, emails or uploads while holding `bash` with a credential. Replace `bash` with a custom tool that does one thing, such as booking a visit. The company's application runs that tool, checks its input and holds the key.

If the agent must keep `bash`, a person should approve each call through `always_ask`. The Python entry in the agent toolset's `configs`:

```python
{"name": "bash", "enabled": True, "permission_policy": {"type": "always_ask"}}
```

The `auto` policy is not a human checkpoint, so it does not replace that review.